**New members arriving without a seat in Claude for Government**

People who join a Claude for Government organization may land with no seat, which leaves them unable to send messages. The fix comes from the organization's tenant administrator or from whichever organization manages its billing account. To see whether this is happening, an organization owner opens **Settings > Readiness** and looks for an unfinished check titled **Allocate seats**.